A logistics dashboard's route-summary assistant had been fixed to US processing. A developer then raised its effort level, and afterward the region setting was gone from the response. This was the Python SDK call:

```python
client.beta.agents.update(
    agent.id,
    version=agent.version,
    model={"id": "claude-opus-5-6", "effort": "high"},
)
```

In Claude Managed Agents (beta), an update to an agent preserves top-level fields that are omitted, but `model` isn't merged. A supplied `model` replaces the stored object as a whole, and model fields missing from it are not kept. Since the call had no `inference_geo`, it cleared the agent's inference geo pin. The lone exception to this replacement is `effort`, which survives when the model `id` is unchanged.

To keep the pin, repeat it whenever `model` is sent:

```python
model={"id": "claude-opus-5-6", "effort": "high", "inference_geo": "us"}
```